**How to set up the knowledge-wiki quickstart**

These steps prepare the knowledge-wiki quickstart from the anthropics/claude-quickstarts repository, which builds a wiki from SEC filings and answers questions from it.

1. **Check the prerequisites.** The notebook needs Python 3.11 or later and the public `anthropic` Python SDK, version 2.0 or later. Everything runs on Managed Agents (beta), which supplies the memory stores, agents, sessions and dynamic workflows. It is enabled by default for API organizations, and the SDK sends the beta headers. A permission error from `client.beta.agents.create` is a matter for your organization's admin.

2. **Have credentials available.** The client is constructed with no credential arguments and follows the standard Anthropic credential chain. It picks up whichever applies: `ANTHROPIC_API_KEY` in the environment or a `.env` file, an `ant auth login` profile (`ant` CLI version 2.0 or later), or Workload Identity Federation.

3. **Take the fast route,** in which Claude drives the setup:

```bash
cd managed-agents/knowledge-wiki
claude "walk me through setting up the knowledge-wiki quickstart"
```

4. **Or work by hand.** The SEC asks for a contact, which `EDGAR_USER_AGENT` supplies. The `core` tier is 8 filings and 2.8 MB of text, and it is what the recorded run used.

```bash
pip install -r requirements.txt
export EDGAR_USER_AGENT="your-name your-email"
python3 fetch_data_room.py --tier=core
jupyter lab distill_documents_into_knowledge_wiki.ipynb
```

5. **Refresh the manifests only if you want to.** Manifests are the size-tiered lists of documents to fetch, and all five ship with the folder. `build_manifest.py` optionally refreshes four of them from SEC EDGAR: quickstart, mini, standard and full. It never rewrites core, because `manifest_core.json`, the default tier, is a fixed list. If you use the script, run it before fetching, not after.